**Why Enterprise users may be unable to install an artifact as an app**

Users on a Claude Enterprise plan can't install artifacts as apps until an admin allows it, whereas Team plans generally allow it from the start. The difference comes from the defaults of a beta organization setting called Install as app, which starts off on Enterprise and on for Team. An admin looking to enable it in Organization settings > Artifacts should first confirm that Artifacts itself is on, since Install as app depends on it.